Context editing is a beta feature, so a Python request has to opt in to it. With the Anthropic Python SDK, opting in means creating the message through `client.beta.messages.create` and naming the feature's beta header in the `betas` list. Note that the header's wording differs from the feature's name: it says "context-management", and its full value is `context-management-2025-06-27`.

```python
client = Anthropic()

response = client.beta.messages.create(
    betas=["context-management-2025-06-27"],
    model="claude-opus-5-6",
    max_tokens=1024,
    messages=[{"role": "user", "content": "Hello, Claude"}],
)
```